Suppose ingestion code meets a `status` of `accepted_risk`, or a `type` of `org_security_control_attestation_updated`, and was written with no knowledge of either. The correct behavior is to let the value through. Passing along unfamiliar activity types and unfamiliar field values is expected of any handler that ingests the Compliance API Activity Feed, and it is one of the things to confirm so that Security posture activities, which record changes to security control attestations, reach a SIEM system.